Most weeks, a scientific journal's editorial agent handles a few manuscripts with two helpers. Twice a year it must check reference formatting in 300 conference papers, and the developer has been feeding those in by hand, batch after batch.

Dynamic workflows in Claude Managed Agents (beta) fit this job: a workflow run handles work with many pieces better than a roster of helpers does. Workflows are on by default with the `multiagent_20261001` type and are recommended for every team, unless the user has ruled them out or asked to keep cost down. The `system` prompt names the tasks that start a run, such as reviewing hundreds of documents, cross-checking many sources or repeating one step across many items. Python SDK arguments to `client.beta.agents.create`:

```python
system="When asked to check a whole proceedings volume, start a workflow run.",
multiagent={"type": "multiagent_20261001",
            "subagents": {"type": "enabled", "predefined_agents": [{"type": "self"}]},
            "workflows": {"type": "enabled"}},
```

With workflows on, give the session a budget; its amount is in cents ("500" is $5).